Holding a file ID from Anthropic's API, a student writing a Rust utility tries `client.files().retrieve(...)` to save the file to disk and finds that no method has that name.

The Anthropic Rust SDK (`anthropic-sdk-rust`) splits file fetching into two methods, depending on whether the caller wants the contents or the information about the file. `client.files().download(FileDownloadParams)` calls `GET /v1/files/{file_id}/content` and returns a `ByteStream` with the contents. `client.files().retrieve_metadata(FileRetrieveMetadataParams)` calls `GET /v1/files/{file_id}` and returns `FileMetadata`.

```rust
client.files().download(download_params).await          // ByteStream
client.files().retrieve_metadata(metadata_params).await // FileMetadata
```

Since the student wants the bytes on disk, `download` with a `FileDownloadParams` is the call to make.